`MAINTAINERS.md` is the maintainer list of the Model Context Protocol (MCP) project, kept in the `modelcontextprotocol/modelcontextprotocol` GitHub repository. It lists the current Maintainers, who drive components such as SDKs and documentation, and the current Working Groups, which develop concrete solutions for MCP. Its address is https://github.com/modelcontextprotocol/modelcontextprotocol/blob/main/MAINTAINERS.md.